**I'm an org owner. If we switch on read-only mode for Claude Tag, can I still override things in claude.ai when I need to?**

Not for changes that the mode refuses. Claude Tag read-only mode restricts the manual changes that people make in claude.ai and Slack, and while it is on, a refused change is refused even for an organization owner. Owner status gives you no bypass. The mode refuses some changes and allows others, so it is a set of rules more than a total freeze.

Check your eligibility as well. The Claude Tag API is in beta, under the beta header `experimental-claude-tag-2026-10-21`, and only Claude Enterprise organizations can use it.